# How to turn on OpenTelemetry monitoring for Cowork

This procedure connects Cowork to an OpenTelemetry (OTel) collector, the service that receives exported events. Before starting, confirm that the organization is on a Team or Enterprise plan, and that anyone whose sessions run on their own computer has Claude desktop app version 1.1.4173 or later.

1. Open **Organization settings > Data and privacy**.
2. Look under **Monitoring** for the Cowork item, which has a name such as **Cowork and Cowork in the cloud**.
3. In **OTLP endpoint**, enter the collector's URL, for example `https://collector.example.com`.
4. For **OTLP protocol**, choose the transport, `http/json` or `http/protobuf`.
5. Put the collector's authentication headers in **OTLP headers**, for example `Authorization=Bearer your-token`.
6. Use **Resource attributes** for the OTel resource attributes that should be attached to exported events, for example `deployment.environment=prod,team=platform`.
7. Optionally, use **Content capture** to pick content that events carry on top of metadata, such as **Tool inputs**. These checkboxes aren't available to every organization yet.
8. Save the settings.
9. Start a new Cowork session. Cowork reads its settings at session start, so a session that was already running can keep the old configuration.

No step involves the **Additional allowed domains** field in **Organization settings > Capabilities**, and the collector does not need to be listed there. When sessions run in the Cowork VM and the organization restricts network egress, Cowork places the collector's hostname on the session's allowlist without any action from an administrator.